**A refused edit at the start of a task**

Sofia, a mobile developer, reads the transcript of a task she started with `claude --bg` and finds that a file edit in her project folder was refused. She wonders whether her file permissions are wrong.

One likely explanation is how Claude Code isolates background sessions. Such a session starts in the working directory, and before editing files Claude moves it into its own git worktree under `.claude/worktrees/`. In a session that Claude isolates, the `Edit`, `Write` and `NotebookEdit` tools refuse main checkout paths under the current directory until that move has happened.

The refusal applies only to sessions that Claude isolates. A session that Sofia already had open and sent to the background with `←` or `/background` skips the worktree and keeps editing files where it was working.